To refuse a tool call without editing the tool function, a Ruby agent on the Claude tool runner (beta) can read the yielded message inside `each_message` and supply the assistant message plus a `tool_result` for every call:

```ruby
runner.feed_messages({ role: "assistant", content: message.content }, { role: "user", content: tool_results })
```

Cap the number of turns, and count them yourself, since Ruby's `max_iterations` ignores these ones. The move is called a take-over. It also works in TypeScript, Java and PHP; it does not stop the function in Python or C#, and Go has none.